# Class Reference: VideoCanvasManager in the Zoom Plugin's Windows Example

`VideoCanvasManager` is a C++ class defined in `video-rendering.md`, a Windows Video SDK example that ships with the Zoom plugin at `partner-built/zoom-plugin` in Anthropic's knowledge-work-plugins GitHub repository. That file supplies code for subscribing to and displaying video with the Zoom Video SDK Canvas API.

## Header setup

`VideoCanvasManager.h` pulls in `windows.h` and the SDK header `"zoom_video_sdk_interface.h"`, then applies the `USING_ZOOM_VIDEO_SDK_NAMESPACE` macro:

```cpp
#pragma once
#include <windows.h>
#include <map>
#include <vector>
#include "zoom_video_sdk_interface.h"

USING_ZOOM_VIDEO_SDK_NAMESPACE
```

## Construction and public methods

The constructor takes two arguments, a parent window handle (`HWND`) and an `IZoomVideoSDK*`. Five public methods follow the constructor and destructor. One subscribes to self video, two subscribe to or unsubscribe from a remote user, one handles cleanup and one handles layout.

```cpp
VideoCanvasManager(HWND parentWindow, IZoomVideoSDK* sdk);
~VideoCanvasManager();

void SubscribeToSelf();
void SubscribeToUser(IZoomVideoSDKUser* user);
void UnsubscribeFromUser(IZoomVideoSDKUser* user);
void UnsubscribeAll();
void UpdateLayout();
```

## Private state

Self video, meaning the local user's own video, is stored apart from everyone else's, as one window handle and one `IZoomVideoSDKCanvas*`. Remote users are tracked in a pair of `std::map` members, both keyed by `IZoomVideoSDKUser*`. The first map gives a user's window and the second gives that user's canvas.

```cpp
HWND m_selfVideoWindow;
IZoomVideoSDKCanvas* m_selfCanvas;

std::map<IZoomVideoSDKUser*, HWND> m_userWindows;
std::map<IZoomVideoSDKUser*, IZoomVideoSDKCanvas*> m_userCanvases;
```